The more an AI tool is told about a project, the more precise and useful its write-up of AI's involvement will be. A good opening prompt therefore names the tasks given to Claude, the material supplied, the author's review against the original documents, and the corrections and additions made. It can end with a request such as "Keep it concise but specific." Writing this prompt is the first step, describing the project and AI's role, in drafting an AI diligence statement with AI.